A university's reporting portal has an organization picker fed by a hard-coded list of Claude organization names and IDs. Whenever a new organization is linked under the Claude Enterprise parent, someone has to edit the config file.

The List organizations endpoint of the Compliance API returns every organization that a Compliance Access Key covers, so the picker can be populated from it. The key needs the `read:compliance_org_data` scope.

```bash
curl --fail-with-body -sS \
  "https://api.anthropic.com/v1/compliance/organizations" \
  -H "x-api-key: $ANTHROPIC_COMPLIANCE_ACCESS_KEY" \
  -H "anthropic-version: 2026-10-21"
```

The response holds a `data` array of records, each with `uuid`, `name`, `created_at` and `organization_type`, sorted by `created_at` ascending. The oldest organization therefore comes first. Beside `data` are `has_more` and `next_page` for pagination. The portal can display `name` and store `uuid`, the canonical identifier for later lookups.